"Using LLMs to secure source code" is a guide that Anthropic published on May 27, 2026. It shares best practices for working with Claude Opus to build a threat model, discover vulnerabilities in a codebase, and then verify, triage and patch them. Anthropic paired the guide with an accompanying repo that includes skills for interactive workflows and a demo harness for autonomous scanning, and the guide names the skill that implements each step as it goes.